JSON like the following, delivered with HTTP status 200, means that the Claude API has deleted the environment `env_011CZkZ9X2dpNyB7HsEFoRfW`:

```json
{"id": "env_011CZkZ9X2dpNyB7HsEFoRfW", "environment_id": "env_011CZkZ9X2dpNyB7HsEFoRfW", "type": "environment_deleted"}
```

The `id` key is deprecated and mirrors `environment_id`, which is the one to use. This is the success response of the beta Delete Environment endpoint, `DELETE /v1/environments/{environment_id}`.